# Briefing: Ketryx in the Claude Marketplace

Ketryx has a listing in the Claude marketplace on claude.com, at `claude.com/marketplace/plugins/ketryx`. The one-line description under its name reads "Search and explore regulated software lifecycle data," and the page offers an "Add to Claude" link for adding it to Claude.

**What the listing claims.** The listing calls the offering Ketryx MCP and says that it gives a user's AI tools direct access to the user's unified compliance data. The use it describes begins with a question: a person asks something about compliance and, in the listing's words, gets "instant, auditable answers." These are the listing's own descriptions of the product.

**Where the answers come from.** According to the listing, the answers reach across the user's entire toolchain, meaning the set of software systems the user works with. Six systems are named:

1. Jira
2. JAMA
3. GitHub
4. TestRail
5. Polarion
6. Azure DevOps

**How the parts relate.** The short description identifies the subject matter, which is regulated software lifecycle data, and two activities, searching and exploring. The longer statement adds who gets access (the user's AI tools), what they get access to (unified compliance data), and how far an answer extends (across the toolchain of Jira, JAMA, GitHub, TestRail, Polarion, and Azure DevOps).